**Finding the current version of a memory**

No flag on a memory version says that it is the latest. To work out which version contains a memory's current content, compare the version IDs (values shaped like `memver_...`) against the ID that the memory itself reports. In the Anthropic Terraform provider, that ID is read from the `anthropic_beta_memory` data source, where the attribute is called `memory_version_id`.